A skeptical senior counsel listens to a colleague's pitch for Claude and asks one question: do the lawyers at the company that makes it use it for their own work, and for what?

Anthropic says they do. Its blog article "How Anthropic uses Claude for legal work" is a look at how the company's own legal team uses Claude in daily practice. Anthropic's guide "Claude for the legal industry" lists the article among its resources and names three areas that it covers: PIAs, marketing review, and contract redlining. The colleague can point the senior counsel to that article, making clear that it is Anthropic's account of its own team. If the counsel's main interest is marking up agreements, contract redlining is the area to read about.